**The range of cosine similarity**

Cosine similarity, the cosine of the angle between two vectors, gives results from -1 to 1. Claude Academy's "Building with the Claude API" course uses it to compare embeddings (numerical representations of text) in retrieval-augmented generation (RAG) and reads the scale this way:

- Close to 1: high similarity.
- 0: the vectors are perpendicular, so there is no relationship.
- Close to -1: very different.

A score of 0.983 between a query and a text chunk therefore signals very high similarity.